"Mods", as the anthropics/claude-code-playground repository uses the word, are plugins that change what Claude Code does or draw their own UI. The repository, a playground maintained by Anthropic's DevRel team and not an official Anthropic product, keeps them in the `claude-code/mods/` directory, with one folder per mod.